**Wrote an HTTP handler to inject the beta header for Managed Agents calls. Still needed with the C# SDK?** Also, my imports are a mess; any rule for them?

Remove the handler. Claude Managed Agents methods live under `client.Beta` in the C# SDK, and those methods attach their beta header on their own.

Imports follow the resource name. Types for `client.Beta.Vaults` are in `Anthropic.Models.Beta.Vaults`, and the same pattern applies elsewhere, so code that creates an agent and an environment starts with:

```csharp
using Anthropic.Models.Beta.Agents;
using Anthropic.Models.Beta.Environments;
```

When you need a binding you haven't seen before, look it up in the SDK repository instead of guessing at its name.